An auto repair shop owner advertises on two platforms, has connected neither, and wants to know whether results are improving.

The ad-manager skill in Anthropic's Small Business plugin treats CSV export as the default path, not the fallback, and gives Claude plain instructions to pass along:

- **Google Ads:** "In Google Ads, go to Campaigns, set the date range to last 30 days, click the download icon, choose CSV."
- **TikTok:** "Ads Manager, Campaign tab, Export, last 30 days."

Because his question is about trend rather than this month alone, the skill has Claude ask for a 90-day export too and explain the reason: "30 days tells us where we are, 90 tells us which way it's moving."